**Total beginner, following a course that uses Claude Haiku 3 for the exercises. Is it fine to stick with it?**

The exercises won't run on that model. Anthropic retired Claude Haiku 3, whose model ID is `claude-3-haiku-20240307`, on April 20, 2026. From that date, all requests to the model return an error, so your prompt and your setup aren't the cause if a call with that ID fails, and sending the request again won't help.

The recommended upgrade was Claude Haiku 4.5. Search the course's sample code for `claude-3-haiku-20240307` and point those Claude API calls at Claude Haiku 4.5 instead.